Security vulnerabilities in Anthropic's own code had already been caught and kept from shipping by August 6, 2025, the company said in an announcement that day. Anthropic explained that it runs automated reviews to help secure what its team sends to production, and that this covers the code of Claude Code too. The catches were credited to the security review GitHub action for Claude Code, one of two features announced along with the `/security-review` command.